Pre-reading every subskill file wastes context and memory, so Anthropic's protocol skill has Claude open each step's instruction file only at the moment that step runs. Steps recorded as finished in the metadata are passed over. In the shorter of its two workflows, that means at most two files are executed: `references/00-initialize-intervention.md` for Step 0 (gathering details of the intervention) and `references/01-research-protocols.md` for Step 1 (clinical research and FDA guidance). This is the Research Only workflow of the clinical-trial-protocol-skill in the anthropics/life-sciences repository.